The "agentic loop" is the Claude Code team's name for the cycle that every prompt starts. Claude gathers context, takes action, checks its work, repeats if needed, and responds. The loop is manual, with the user directing each turn: once Claude hands back something it believes works, the user checks the result by hand and writes the next prompt. The team's example is asking Claude to create a like button, where it reads the code, makes the edit and runs the tests.